**Q: If I set srt's `ambiguousRequestTarget` to `"asSpelled"`, the proxy passes along any target at all, yes?**

It doesn't. The Anthropic Sandbox Runtime (srt) proxy answers 400 in every mode of that setting, and records a violation, for a target that is not origin form, an absolute `http(s)` URI, or `*` for `OPTIONS`. The same goes for a target with bytes that are not UTF-8.

Inside a TLS-terminated tunnel, with or without a `filterRequest` callback, a request the runtime's own HTTP parser refuses also gets a 400 and a violation, and it ends the tunnel. The cases are a raw byte outside ASCII in the target, a space, or a malformed header. For example, `/café` has to be sent as `/caf%C3%A9`.